**Fetching Claude Academy enrollments updated within a time window**

To retrieve only the enrollments updated in a given period, send a lower bound, an upper bound, or both as RFC 3339 timestamps, and sort the request with `order_by=updated_at`. Expect a lower bound to be loose, since records updated slightly before it come back too. The lower bounds are `updated_at[gt]` and `updated_at[gte]`, and the upper bounds are `updated_at[lt]` and `updated_at[lte]`. All four are query parameters of List Academy Enrollments, a beta Claude API endpoint for Claude Enterprise organizations that is unavailable to Claude Platform (Claude Console) organizations and those with HIPAA readiness enabled.

```
GET /v1/organizations/academy/enrollments?order_by=updated_at&updated_at[gt]=2026-12-01T00:00:00Z&updated_at[lt]=2026-12-09T00:00:00Z
```